**Questions and answers: "Fighting financial crime with Claude Cowork"**

*Which event included this session?*
It was part of Code w/ Claude 2026, and claude.com has a page for it that identifies it as a session of that event.

*Which product did it concern, and for what purpose?*
The session concerned Claude Cowork. According to its description, it was about leveraging that product to optimize high-stakes workflows and to fight financial crime.

*Did the listed topics include the Model Context Protocol (MCP)?*
Yes. Two of the four listed topics involved MCP, the standard that connects AI applications to tools and data. One was in-house MCPs and the other was MCP gateways.

*What were the other two topics?*
Evals, meaning evaluations of an AI system's performance, were the third item on the list. The fourth was "deploying critical workflows in production for analyst teams."

*Which users did the description name?*
It named analyst teams, as the group for whom critical workflows are deployed in production.

*Can the session be watched after the event?*
Its page on claude.com offers a recording under the label "Watch recording."